# Batched Claude requests run on the default server timeout

A request processed as part of a Claude batch gets the default server timeout, and the request cannot set a different one. Although most beta features can be batched, Server timeout (beta) is an exception. Its parameter, `server_timeout_minutes`, is among the few Messages API parameters that the Message Batches API answers with a validation error.